**No sound or alert when a widget's timer ends**

Someone who expects a ring or a notification when a countdown finishes won't get either from a widget that Claude built for the Android home screen. Reminders on such a widget stay silent in the same way. This limit is part of custom widgets in Claude for Android, a beta feature available to Pro, Max, and Ultra subscribers.